# Worked example: adding billing lookups to a Claude Tag bundle

A support team has a Claude Tag bundle, a set of resources for Claude that attaches to a Slack channel, named "Support tools". An admin wants Claude to look up invoices too, and uses the Claude Tag API, which is in beta for Claude Enterprise organizations. The bundle's `id` is in `BUNDLE_ID`.

The billing service authenticates with a token in an HTTP header, which calls for a `bearer` credential and its `headers` list of `name` and `value` objects. Had the service used a login, the admin would have chosen `basic` with `username` and `password`.

```bash
curl -X POST \
  "https://api.anthropic.com/v1/organizations/claude_tag/bundles/$BUNDLE_ID/credentials" \
  -H "content-type: application/json" \
  -H "x-api-key: $ANTHROPIC_API_KEY" \
  -H "anthropic-version: 2026-10-21" \
  -H "anthropic-beta: experimental-claude-tag-2026-10-21" \
  -d @- <<EOF
{
  "display_name": "Billing API",
  "allowed_hosts": ["billing.example.com"],
  "auth": {
    "type": "bearer",
    "headers": [
      {"name": "Authorization", "value": "Bearer $BILLING_API_KEY"}
    ]
  }
}
EOF
```

The shell fills in the token from `BILLING_API_KEY`. Anyone able to work with Claude where this bundle applies can now have Claude use the credential, so the admin picked a token with minimal access. To confine the credential to invoice paths, the request would also send `path_prefixes` set to `["/v1/invoices/"]`.

Since the old name no longer describes the bundle, the admin renames it. That takes a `POST` to `https://api.anthropic.com/v1/organizations/claude_tag/bundles/$BUNDLE_ID` with the same four headers and the body `{"display_name": "Support and billing tools"}`. The `description` and `instructions` stay as they were, because the request leaves them out. Including either field in such a request would update it.